**Q: When a standard from the Learning Commons Knowledge Graph has children, must `k12-lesson-differentiation` always drill down to one of them?**

It doesn't have to. When the Knowledge Graph tool `find_standard_statement` returns a standard that has children, they arrive in that standard's `subStandards` array. Anthropic's `k12-lesson-differentiation` skill then tells Claude to use whichever is most relevant to the user's request, which may be the standard itself or one of its sub-standards.

Whichever one is chosen becomes the standard that the skill works from. Its verbatim statement text, `code` and `caseIdentifierUUID` are extracted, and the `caseIdentifierUUID` is stored because the later Knowledge Graph calls require it.